**True or false: multi-turn conversations with Claude's refusal fallback middleware**

These statements concern the beta client-side fallback in the Python, TypeScript, C#, Go, Java, PHP, and Ruby SDKs, which resends a refused message to models on your list. The Rust SDK and the `ant` CLI don't have it.

**"After a handover, the next turn automatically goes to the fallback model."** True only with a shared `BetaFallbackState`. The state stores the position of the entry that took over, and later requests given that same state begin at that entry.

**"A state has to map to exactly one conversation."** False. One per conversation is a valid scope, and so is any wider scope that should switch models together.

**"A message thread follows the conversation to the new model."** False. A thread keeps a single model. The middleware replaces `model` while keeping `thread`, so retrying a continue request ends in `thread_fingerprint_mismatch`. Omit `thread`.

**"The tool runner works with the middleware on its defaults."** False for the same reason. It uses a thread unless you turn the thread off.

**"I must delete `fallback` blocks before saving a response."** False. Those handover markers are removed by the middleware just before it sends a request. The exception is a client that has no middleware: it transmits them unchanged, and the API then requires a `server-side-fallback` beta.

**"The middleware scrubs all earlier thinking."** False. In turns without a `fallback` block, thinking blocks go through as they are, and the API is what drops those that the fallback model can't read.